`ANTHROPIC_API_KEY` takes precedence over `ANTHROPIC_AUTH_TOKEN` in Anthropic's SDK and the `ant` CLI. As long as the key variable is set, both send the key and not the token. Using an `org:admin` access token with the Claude Platform Admin API therefore starts with removing it:

```bash
unset ANTHROPIC_API_KEY
```

After the token is exported, every call from that shell carries it, regardless of which CLI profile is active.